Who manages the offering determines how to install the Anthropic Python SDK for Claude Models on Google Cloud. When the offering is the Anthropic managed one, the command is `pip install "anthropic[google_cloud]"`. For the Google managed one, run `pip install "anthropic[vertex]"`. Each offering therefore has its own pip extra, meaning an optional add-on to the `anthropic` package: `google_cloud` for the first and `vertex` for the second.